**How much billing could one edit stop?**

Once customers are linked to an app in Linked billing, the Claude Platform beta, a single admin action can cut off part of your billing or the whole of it. The partial case, in which customers' OAuth tokens can no longer bill, follows from swapping in a different account as operator. The total case, in which nothing bills as your app any more, follows from archiving that account. Both actions concern the app's operator service account.